**I assumed an agent message in Claude Managed Agents would just be a string I could print. In Java it isn't. How do I get the words out?**

An agent message event holds a list of content blocks, so you walk the blocks. Test the event with `isAgentMessage()`, narrow it with `asAgentMessage()`, and loop over `content()`. On each block, `text()` gives an optional text block, and calling `text()` on that gives the printable text:

```java
if (event.isAgentMessage()) {
    event.asAgentMessage().content().forEach(block -> block.text().ifPresent(textBlock -> System.out.print(textBlock.text())));
}
```

Because of `ifPresent`, only blocks that carry text get printed. Place this check inside your loop over `client.beta().sessions().events().streamStreaming(session.id())`; looping over that stream directly requires Anthropic Java SDK 3.3.0 or newer.